**`keep_extract`: a size-aware summarizer for Claude API tool results**

`keep_extract(content)` is a Python helper in the Claude Cookbook's cost optimization guide. A client-side pruning pass calls it on each tool result in an agent's message history. Content under 2,000 characters comes back unchanged. Anything larger is replaced with one line that reports the newline count as rows.

```python
def keep_extract(content):
    if len(content) < 2000:
        return content
    rows = content.count("\n")
    return f"[claims ledger: {rows:,} rows reviewed; full listing dropped after use]"
```

On models that run a preserved thinking check, collapsing an earlier tool result invalidates every later thinking block, so the next request can be rejected.